A technical writer inherited a script in which Claude Opus 4.1 opens and revises the chapter files of an appliance manual. The script recognizes a short, fixed list of reasons why a reply ended and treats anything else as success. She wants it running on Claude Opus 5.6.

Two migration steps are listed for Claude Opus 4.1 alone among the starting models, and both touch this Messages API script.

The first concerns the text editor tool, which is how the script lets Claude edit the files. If an earlier version of that tool is in use, update it.

The second is the `model_context_window_exceeded` stop reason. A stop reason is the `stop_reason` value on a response, and the code must now handle this one, so it needs its own branch. These two come on top of the other steps for Claude Opus 4.1.